**Where the new role goes in an Update Workspace Member request**

The URL of the Claude API's beta Update Workspace Member endpoint says which Workspace and which User are affected, while the role to assign is sent in the request body. To give the User the developer role, for instance, the caller posts:

```json
{
  "workspace_role": "workspace_developer"
}
```

The field holding the new role is called `workspace_role`, and the type that defines it is `BetaWorkspaceRole`.